**Worked Example: A Customer Health Summary with Claude Cowork and Claude in Chrome**

*The situation.* A team's customer health dashboard sits behind a login and has no connector, so Claude has no direct link to it. A team member wants a one-page summary of every account showing yellow or red, ready by Friday.

*The tools.* Claude Cowork is where she delegates the task and where Claude builds the finished summary. Claude in Chrome lets Claude read, click and navigate pages in her Chrome browser.

*Before starting.* She logs in to the dashboard once in her browser. This step is hers, since Claude can't sign in on anyone's behalf and only uses the session that is already authenticated.

*The request.* In Cowork, she types in plain language:

> Open the customer health dashboard in Chrome, pull every account showing yellow or red, and for each one, pull the past 30 days of activity from the customer's folder in Drive and recent threads in #customer-success in Slack. Build a one-page summary I can review before my Friday call.

*What Claude does.*

1. It hands the browser steps to Claude in Chrome.
2. It takes the account data back from the browser.
3. It gathers the supporting context from Drive and Slack.
4. It builds the one-page summary in her folder.

*The result.* One delegation drew on three sources of context: the dashboard, Drive and Slack. The gathering in the browser and the building in Cowork happened in the same conversation.